**My UI shows a reasoning panel for Claude Sonnet 5.5. Will it always have content if server-side fallback kicks in?**

Not in one specific case. Suppose the Claude Sonnet 5.5 request uses the thinking type `between_tools`, a safety classifier refuses it, and server-side fallback (a Claude API beta enabled with the `fallbacks` field) moves it to Claude Sonnet 5. That attempt runs with thinking switched off:

```json
{"thinking": {"type": "disabled"}}
```

Claude Sonnet 5 then returns no thinking text for the attempt, so your panel needs an empty state. You can't restore the mode through a list entry, because an entry's `thinking` isn't allowed to have the type `between_tools`.